`security-review.md` is the file to copy when customizing Claude Code's `/security-review` command. The default command is designed to work well in most cases, but it can be adapted to specific security needs in two steps:

1. Copy `security-review.md` from `.claude/commands/` in the anthropics/claude-code-security-review repository into your project's `.claude/commands/` folder.
2. Edit the copied file to customize the security analysis.

One example edit is adding organization-specific directions to the false positive filtering instructions.